**PNG seems like the obvious pick for charts. Why does the zoom tool in the Claude Cookbook hand its magnified crops back to Claude as JPEG?**

The reason is request size. The zoom tool crops a region Claude asks for and scales it up to the largest size the model's image budget allows, which is 2576 pixels per side and 4784 visual tokens for claude-fable-5. Tool results accumulate in the conversation, and each zoom call re-sends that conversation. A few full-budget PNG crops of a detailed chart can exceed the Claude API's 32 MB request size limit, so the tool returns JPEG.

The Python code saves those JPEGs with Pillow using `quality` 92 and `subsampling` 0. That subsampling setting keeps full chroma resolution, because 4:2:0 subsampling can smear 1–2 pixel colored chart lines in a magnified crop.